**Making a widget look native in a Claude conversation**

To appear as part of a Claude conversation instead of a box embedded in it, a widget needs two things: a transparent background, and text and borders styled with values that come from the host. Doing both also means the widget tracks whichever mode the user is in, light or dark, automatically. For MCP Apps, those host-provided values are called style variables, which Claude passes to the app as CSS custom properties.